# How to Review a Single Page with the seo-ai-visibility Checklist

These steps apply the per-page and content checks from the audit checklist in the seo-ai-visibility skill, part of Anthropic's Small Business plugin.

1. **Read the title tag.** It should be present, unique, under about 60 characters, and say what the page is.
2. **Read the meta description.** It should be present, unique, under about 155 characters, and sound as though a person wrote it.
3. **Count the H1 headings.** There should be exactly one, and it should match the page's subject. The H2 and H3 headings should nest sensibly instead of being picked for their appearance.
4. **Inspect image alt text.** It passes when it describes the image and fails when it is a list of keywords.
5. **Trace internal links.** What the checklist calls money pages should be reachable within two clicks of the homepage.
6. **Compare contact details.** The name, address and phone number should be the same on every page.
7. **Judge the length.** There is no target word count. The page needs enough words to answer the question, since "thin is a symptom, not the disease."
8. **Ask the content questions.** Decide whether the page answers something a customer would actually type or say aloud, and whether price range, service area, hours and what is included are stated plainly or buried in marketing prose. Look for statements contradicted elsewhere on the site; the checklist calls two different phone numbers common and costly. Check for outdated prices, staff, service areas or copyright year. Finally, note whether each real service has a page of its own or one page lists everything.